**The old prompt says nothing about starting runs**

A prompt written for a `coordinator`-type agent in Claude Managed Agents (beta) had no reason to mention workflow runs, as that type can't start them. Upgrading to `multiagent_20261001` usually brings the ability along, unless the owner has declined workflows or needs a low-cost agent. The instructions then need a sentence on timing, such as "For a change across many files, start a workflow run." That sentence goes into `system`, and it is sent in the very `agents.update()` request that sets `workflows: {"type": "enabled"}`.